**Who has the answer on customer eligibility for a non-promptable offering when it isn't EFS on Claude Platform?**

It depends on what you offer. A non-promptable offering is one where your product reliably limits what end customers (your own customers) can tell Claude, what they get back, or both.

If you offer Enterprise Frontier Safeguards (EFS) on a cloud platform, start with Anthropic's requirements for each kind of offering, promptable and non-promptable. Claude Platform on AWS belongs in this cloud group.

If you offer zero data retention (ZDR), available on certain models, ask your Anthropic account team how the eligibility check applies to your offering.

The rule that lets a non-promptable offering serve all of its end customers is stated for EFS on Claude Platform, so check these routes before relying on it elsewhere.